`mcp__memory`, added to `disabledBuiltinTools`, turns memory off in the Claude tab of Claude Desktop. Memory there changed in v20.24353.0 (2027-01-05) for third-party (3P) deployments: after Claude has answered, it goes over the conversation again to save what users mentioned in passing. The extra pass uses more of the organization's tokens.